A restaurant group's developer syncs location names from two systems into labels on Claude projects. She finds two entries that both read "Café Nord" on screen, yet they are treated as different. One system stores "é" as a single character, and the other stores "e" followed by a combining accent.

This follows from the exact-match rule for project tags in the Claude Admin API (beta, header `ce-project-tags-2026-10-09`). The same text in two Unicode forms counts as two values. Values are also compared with case, so `Nord` and `nord` differ.

Names follow the same rule. A name sent in `tags` must match a tag key's `key` exactly, including case, so `Location` doesn't match a key named `location`.

Her fix is to copy each name from the `key` of the tag key, and to convert values to one Unicode form and one capitalization before sending them.